**No silent gaps in a litigation practice profile**

A practice profile must never be written with gaps that the user does not know about. A question that merely scrolled past should not end up marked `[PLACEHOLDER]`, because that marker is meant to record that the user chose to skip. Questions that were never asked also cannot be covered by the `LIMITED DATA` footer, which is reserved for cases where the uploaded exemplars, called seed documents, are thin. The cold-start-interview skill of the litigation-legal plugin in anthropics/claude-for-legal sets this rule for Claude.